A trade journalist covering the marketing industry is trying to explain why service firms are changing how they work. She needs a named company that has spelled out what pushed it.

In Anthropic's case study, JAKALA, a Milan-based data and AI company, identifies two outside pressures that preceded its adoption of Claude. First, generative AI engines were displacing traditional search as the way customers find brands, and JAKALA's clients had no established way to measure brand visibility inside those engines. Second, the economics of labor-intensive delivery were tightening. Amedeo Guffanti, Global Managing Director of JAKALA's Activation Business Line, said: "If we did not evolve our delivery model from labor-intensive execution to AI-augmented service, our ability to keep investing in higher-value work for clients would erode."